**What "organizing its thoughts" means in a long Claude conversation**

Now and then, someone deep in a lengthy conversation on a paid Claude plan sees Claude "organizing its thoughts." At that point older messages are being summarized because the conversation is nearing its context window limit. Nothing is removed from the chat history: all of it is kept, and Claude is still able to refer back to the summarized parts. This is automatic context management, a feature that depends on code execution being enabled.